Held-away accounts, in the portfolio-rebalance-review skill of Anthropic's Claude for Financial Advisors plugin, are accounts a household keeps outside the system the review is pulling from, such as a spouse's 401k or assets at another custodian. The skill has Claude ask the advisor whether any such accounts are relevant to wash-sale coordination or to the overall allocation picture. If the answer is yes, Claude requests those holdings manually, since there is no connector for outside accounts.